`disabledBuiltinTools`, placed in a Claude apps gateway policy's `desktop` block, adds to the tools disabled in Claude Desktop. The gateway already derives a disabled-tools list from bare tool-name entries in the policy's `permissions.deny`, meaning entries that name a tool without a scope. It serves the union of that derived list and your `disabledBuiltinTools` value. You can therefore disable more tools with the key, but it can't re-enable one disabled through `permissions.deny`. Setting it requires Claude Code v2.1.232 or later on the gateway server.